Building new data visualization portals, making sense of complex data sets, learning new topics and gathering information for better decisions were the uses that Professor Daniel MacArthur listed for one AI tool. MacArthur, jointly based at the Garvan Institute and the Murdoch Children's Research Institute, told Anthropic that it had "completely transformed" his work both as a scientist and as a leader. The tool he named was Claude Code.